**My Claude Managed Agents webhook endpoint was disabled with `auto-disabled: endpoint URL resolved to an invalid address`. What does that mean?**

The endpoint's URL resolved to a non-public IP address when Anthropic connected to it. In Claude Managed Agents webhooks (beta), that sets the endpoint to `disabled` immediately, with no period of sustained failures needed first. The text you quoted is the machine-readable `disabled_reason` for this case.

Check what the hostname resolves to and make it point to a public IP address. Endpoint URLs must be HTTPS on port 443 with a publicly resolvable hostname. After fixing the address, re-enable the endpoint in the Claude Console. Events emitted while it was disabled aren't replayed.